**Q: I'm assembling a table of every plugin in our Claude Enterprise organization next to who has access. Does one endpoint give me that second column?**

You'll need two, and the plugin's owner decides which applies. In the Plugins API, access to an organization-owned plugin is read from its installation settings:

```http
GET /v1/organizations/plugins/{plugin_id}/installation_settings
```

When a member has shared a plugin of their own, the people it was shared with come from shares:

```http
GET /v1/organizations/plugins/{plugin_id}/shares
```

If the table later gains edit buttons, leave them off the shares rows. Shares are read-only, and the API offers no request that adds or removes one.